**Q: Architecture question: whose job is it to store chat history, mine or Anthropic's? And do I really resend everything on every Claude API request?**

It is your application's job. The Claude API is stateless, meaning that a request is handled from what it contains. Your code keeps the list of earlier turns and sends the whole list each time, with the newest user message at the end. In the Anthropic Python SDK:

```python
response = client.messages.create(
    model="claude-opus-5-6",
    max_tokens=16000,
    messages=[
        {"role": "user", "content": "Suggest a name for my bakery."},
        {"role": "assistant", "content": "How about Rise and Shine?"},
        {"role": "user", "content": "Give me a shorter one."},
    ],
)
```

There is one exception to resending the full history: using a message thread. Without a thread, plan on storing and sending every turn.